The final course quiz of "AI Fluency for students" is the last step of that Claude Academy course. It contains 8 questions, and a learner reaches it after working through the rest of the material. A student who wants to know how much assessment to expect at the close of the course can plan on answering those 8 questions, which look back over what the course taught.